The quick start in the `video-sdk/linux` skill of the partner-built Zoom plugin for Claude joins a Zoom Video SDK session in four steps. It creates the SDK object, initializes it with a `ZoomVideoSDKInitParams`, registers a delegate as a listener, and joins with a `ZoomVideoSDKSessionContext`. The join call returns an `IZoomVideoSDKSession*`. With the field assignments left out, the code is:

```cpp
// 1. Create SDK
IZoomVideoSDK* sdk = CreateZoomVideoSDKObj();

// 2. Initialize
ZoomVideoSDKInitParams init_params;
sdk->initialize(init_params);

// 3. Add delegate
sdk->addListener(myDelegate);

// 4. Join session
ZoomVideoSDKSessionContext ctx;
IZoomVideoSDKSession* session = sdk->joinSession(ctx);
```